At a manufacturing firm, outbound traffic passes through a corporate forward proxy. The stack that connects Claude to a machine-maintenance server is already deployed, but its client component logs that it doesn't trust the certificate it was shown.

This is the tunnel client in MCP tunnels for Claude Enterprise, and the log line is `certificate signed by unknown authority`. The fix lies in the forward proxy setup. The engineer follows the forward proxy instructions starting from **Choose what the forward proxy inspects**. On reaching **Continue the deployment**, she uses the case for a running stack, because the error came from the tunnel client's log. The same message can also come from the setup component, where the instructions start at the same place but the case to choose is the one for a failed setup.